While preparing an internal procurement chatbot, a developer learns that his company already signed a Business Associate Agreement (BAA) with Anthropic. A colleague says this shuts them out of the safeguards program entirely, and the project stalls.

The colleague has merged two separate things. On Claude Models on Google Cloud (Anthropic managed), a BAA alone doesn't prevent use of Enterprise Frontier Safeguards (EFS), which is in beta. A BAA does rule out EFS on two other platforms. What blocks EFS for a given organization is having HIPAA readiness turned on, a setting that itself needs a BAA.

So the developer checks whether his organization has HIPAA readiness on. If it does, that organization can't get EFS. One further case matters: a company with both a BAA and Legacy Zero Data Retention (ZDR) should use EFS in a new organization.